**Can I get the numbers from the Claude Console usage dashboards programmatically?**

Yes. The Usage and Cost API, a legacy API supported for Claude Console organizations, gives programmatic, granular access to your organization's historical Claude API usage and cost data. It consists of two endpoints: `/v1/organizations/usage_report/messages` for usage and `/v1/organizations/cost_report` for cost. The data is similar to what the Console displays on its Usage page (`platform.claude.com/spending/api-usage`) and Cost page (`platform.claude.com/spending/cost`).

This cURL request fetches seven days of daily usage with an Admin API key:

```bash
curl "https://api.anthropic.com/v1/organizations/usage_report/messages?\
starting_at=2025-01-08T00:00:00Z&\
ending_at=2025-01-15T00:00:00Z&\
bucket_width=1d" \
  -H "anthropic-version: 2026-10-21" \
  -H "x-api-key: $ANTHROPIC_ADMIN_KEY"
```

New integrations should use the Usage and Cost Analytics API (beta).